**What `$.ui.open` does and does not do**

In a Claude Code mod, a plugin with hook code, `$.ui.open` only tells Claude Code that a pane exists. The call draws nothing. After it, Claude Code fires the `ui.render` event to ask the mod what goes in the pane, and the mod's hook for that event returns the content. This JavaScript line therefore announces the pane without filling it:

```javascript
await $.ui.open({ id: 'hello-tabs' })
```